Courtroom5, a plugin in the Claude marketplace, describes its audience with a number. According to its listing, it "provides legal guidance to the 80% of civil litigants who appear in court without an attorney." The 80% figure is the listing's own claim, and it refers to parties in civil cases who represent themselves.